The MCP Financial Services Interest Group (FSIG) publishes its meeting records on GitHub Discussions, as Model Context Protocol (MCP) meeting governance requires. Before a meeting, the agenda or a link to it is posted in the Meeting Notes category. The notes are then published to that same discussion within 48 hours.